A callback that signs assertions for short-lived model gateway tokens can tell who created the session behind each request from a self-hosted Claude Managed Agents server. An issuer of `cma` with a subject of `server` means that the session was created with the server API key. A single sign-on caller appears instead with its `issuer_url` as the issuer and its own subject, as in this example:

```json
{
  "issuer": "https://login.example.com/oauth2/default",
  "subject": "00u1a2b3c4d5e6f7g8h9"
}
```

This object arrives as `principal` in the `POST` body that the `oauth_exchange` supplier sends to the callback.